# Walkthrough: pre-checking a private marketplace repository from a ZIP file

The Plugins API's `validate_repository` endpoint reads only public GitHub repositories. For a private repository, or one on another host, a Claude Enterprise organization uploads a `.zip` of the marketplace directory to `validate_archive`. With the Anthropic Python SDK and an Enterprise Admin API key holding `read:plugins` or `write:plugins`:

```python
import anthropic

client = anthropic.Anthropic()

with open("marketplace.zip", "rb") as archive:
    report = client.organization.plugin_marketplaces.validate_archive(archive=archive)

print(f"valid: {str(report.valid).lower()}")
print(f"total_plugin_count: {report.total_plugin_count}")
```

**If the request fails.** A `400` points at the form. The body has to be `multipart/form-data` containing one `archive` part, sent as a file part with a file name, and no other field. A missing or repeated `archive` fails the same way. A `413` means the part, or the request's declared body length, is over 32 MB. The two remedies are validating the repository by URL and trimming the archive, and only trimming helps while the repository is private.

**If it prints `valid: true`.** The result says that `marketplace.json` is well-formed and that validation found no plugin to skip. It does not predict a successful synchronization, because validation stops at the content checks a synchronization begins with and never runs the content scan. Files that the scan cannot check cause no error here.

**After the marketplace synchronizes.** Suppose content scanning is on and two plugins contain such files. `ticket-triage` was already in the marketplace, so its update is skipped if the synchronization finds the problem, and the version served to members does not change. `log-insights` is new to the marketplace, so it is stored, its scan ends `errored`, and it is withheld from members.